Turning on enforcement of prompt verdicts at a pace the organization chooses is possible in Claude Enterprise through three options. They are shadow mode, a rollout percentage, and role exclusions. All three belong to inference hooks, the security feature that waits for an AI security server to allow or deny each governed prompt before inference starts.